Stopped installs count when an engineer lists the certificate authorities (CAs) in use on a Claude Enterprise MCP tunnel. So do installs that sit on the same cluster or host as another install. During the tunnel check, print a CA fingerprint for every one of these installs of the tunnel stack, running or not. A host that was added to an install uses the CA of its first host.